**I assumed I need a separate `headersHelper` script for every MCP server in Claude Code. Is there a way for one script to tell which server it's working for?**

One script can cover several servers. Claude Code 2.1.85, released March 26, 2026, added two environment variables to MCP `headersHelper` scripts: `CLAUDE_CODE_MCP_SERVER_NAME` and `CLAUDE_CODE_MCP_SERVER_URL`. MCP is the Model Context Protocol, the standard that Claude Code uses to connect to these servers.

Your helper can read the two variables to get the server's name and URL, then branch on either value. The release added them so that a single helper could serve multiple MCP servers. They require 2.1.85 or later, which `claude --version` will confirm.